**Q: Which Admin API call puts a new option on a project tag's list of values?**

Use the Add Project Tag Value endpoint of the Claude Admin API: `POST /v1/organizations/apps/project_tag_keys/{project_tag_key_id}/values`. It adds one value to a tag key's list. The path parameter `project_tag_key_id` identifies the tag key, and that ID carries the prefix `tkey_`. The text to add goes in the `value` field of the JSON body.

The Admin API for project tags is in beta for eligible Claude Enterprise organizations, so the request needs the header `anthropic-beta: ce-project-tags-2026-10-09`. The call fails with a `400` if the key is archived or if its `allow_any_value` is `true`.